**Owner's reference: project controls in a Claude Team or Enterprise organization**

**"Share projects."** This setting governs whether users can share classic projects. An owner can switch it off for the organization, and on Enterprise plans for specific roles. With sharing off, users can't share projects with new users or groups. It does not remove anyone already added: those people and groups retain access. Switching off "Share projects" also switches off "Public projects."

**"Public projects."** Switching this off for the organization turns existing public projects private. A person who could open a project only because it was public loses access. Re-enabling sharing later does not reverse the change, and the projects remain private. Since "Share projects" carries "Public projects" with it, an owner should expect this effect from either switch.

**What existing members can do.** Members of a shared classic project hold one of two permission levels. With "Can view," they see the contents, knowledge, and instructions and can chat in the project without being able to edit it. With "Can edit," they can modify instructions and knowledge, add or remove members, update member settings, and contribute.

**The new version of projects (beta).** Owners also control whether the new version is on for the organization. Users who have it see a Project coordinator switch after clicking "New project" in chat or Cowork. Existing projects do not move on their own: each stays on the current version unless its creator upgrades it.